**Q: How do I limit what Claude Tag can touch on GitHub? Tighten a domain entry?**

Not in an Anthropic-hosted environment. There, GitHub API requests and git operations travel through a separate GitHub proxy, so domain entries, connectors, and the environment's network access setting don't govern them.

What limits them is the set of repositories you granted to the channel, because the GitHub proxy restricts requests to those. One exception matters: git may still be able to clone public repositories that you didn't grant. To change Claude's GitHub reach, change the repositories granted to the channel. Sessions behind a self-hosted Agent Proxy have their own git and GitHub limits, which you should check separately.